`none` and the HMAC algorithms `HS256`, `HS384` and `HS512` are refused for Claude Platform OAuth (beta) client assertions, the JWTs that authenticate an app to `auth.claude.com`. So is every other algorithm outside the accepted list. That list covers three families, `RS`, `ES` and `PS`, each in a 256, 384 and 512 variant, such as `RS256`, `ES384` and `PS512`. It is identical to the list used for Workload Identity Federation.